**Q: How does the long-horizon coding agent demo stop an old state file from ending a new session, and does that affect resumed sessions?**

A: It deletes the file, and only for fresh sessions. In the archived repository anthropics/riv2025-long-horizon-coding-agent-demo, LEARNINGS.md shows the fix applied in `bedrock_entrypoint.py`, which checks two possible locations of `agent_state.json` before the background thread starts:

```python
# Before starting the background thread (only for fresh sessions, not resume):
if not resume_session:
    for stale_path in [
        AGENT_RUNTIME_DIR / "generated-app" / "agent_state.json",
        AGENT_RUNTIME_DIR / "agent_state.json",
    ]:
        if stale_path.exists():
            stale_path.unlink()
            print(f"🧹 Removed stale agent_state.json at {stale_path}")
```

The `if not resume_session` guard means a resumed session skips the deletion. Once the file is absent, `claude_code.py` creates it fresh on startup with `desired_state: "continuous"`, so the "pause" value left by a completed session is gone.